**Q: Before I write a session store from scratch, are there working examples for the Claude Agent SDK that I can read?**

There are, in both SDK repositories. A `SessionStore` adapter mirrors session transcripts to your own backend, and runnable reference adapters live in these folders:

- TypeScript: `examples/session-stores/` in `anthropics/claude-agent-sdk-typescript`
- Python: `examples/session_stores/` in `anthropics/claude-agent-sdk-python`

Note the hyphen in the TypeScript folder name and the underscore in the Python one. Each repository has one adapter per storage type: object store (S3), key-value store (Redis), and relational database or document store (Postgres). Every adapter demonstrates how the two required methods, `append` and `load`, map onto that kind of backend. They aren't published as packages, so you copy the code you want.